Firmware engineers at a drone maker share one coding agent built on Claude Sonnet 5. Most days it explains functions and writes small patches. Occasionally it must port a motor driver to a new chip across many files. They want one control for how much capability, and how much money, a job gets.

The effort parameter in the Claude API is that control. It sets the balance between intelligence and token spend, so lower levels give up capability in exchange for faster speed and lower costs.

On Claude Sonnet 5, effort defaults to `high`, which balances token usage and intelligence for most use cases and suits the daily patches. The driver port belongs at `xhigh`, the recommended setting for the hardest coding and agentic tasks. At either level, leave headroom in `max_tokens`, the hard limit on total output, for thinking and tool calls.